A user on Claude Free, Pro or Max who looks for a switch to stop all location inference will not find one. Protecting users and the business is the reason Anthropic gives for keeping one use permanently on: the country/region-level inference it performs as mandatory collection for platform security and anti-abuse. Anyone who wants to learn more about it is directed to Anthropic's Privacy Policy.